**Q: Just started with Claude Code and Enter sends my prompt before I've finished writing. How do I add a line break? What other editing keys should I know?**

Press Ctrl+J. It runs `chat:newline`, which inserts a newline without submitting. The input actions in `Chat`, Claude Code's keybinding context for the main chat input area, include these defaults:

- `chat:submit` (Enter) submits the message.
- `chat:newline` (Ctrl+J) adds a line.
- `chat:cancel` (Escape) cancels the current input.
- `chat:undo` (Ctrl+_ or Ctrl+Shift+-) undoes the last action.
- `chat:stash` (Ctrl+S) stashes the current prompt.
- `chat:externalEditor` (Ctrl+G or Ctrl+X Ctrl+E) opens an external editor.

If you rebind `chat:externalEditor`, the dispatch input in agent view (`claude agents`) follows that action's single-keystroke bindings too.